**`BetaMessageParam` and `MessageParam`: six role-specific types**

`BetaMessageParam` and `MessageParam` describe messages sent to Claude through the Anthropic SDKs, and each once served every role. In the SDK versions that use API version `2026-10-21`, `MessageParam` is a union of `UserMessageParam`, `AssistantMessageParam` and `SystemMessageParam`. `BetaMessageParam` is divided into `BetaUserMessageParam`, `BetaAssistantMessageParam` and `BetaSystemMessageParam`. Requests the SDK sends keep the same fields and values as before the split.